**Q: What am I committing to when I accept the terms at the end of EFS setup on Claude Platform? I'd like to brief my director first.**

Three points belong in that briefing:

- **Scope:** A single set of terms covers both Enterprise Frontier Safeguards (EFS), which is in beta, and Enterprise Data Controls. One acceptance handles the two.
- **Requirements:** In the Verification Portal, you confirm the program requirements and then accept. Those requirements can take time to meet.
- **Reversibility:** Your company can't undo the acceptance itself.

Because of the last point, read up on what getting access changes for your linked organizations before you accept, while you can still hold off.